A script can push the same agent definition to Claude Managed Agents ten times in a row and add at most one entry to the agent's history. The first push adds an entry if it differs from what is stored, and the other nine change nothing, so each returns the number already in place. Entries are only ever appended and never altered afterward. The counter behind this is the agent's version, an integer that begins at 1 and rises with every `POST /v1/agents/{id}` that really changes the agent.